**Q: I administer Claude Code for our engineering team. How do I stop people from switching into bypass or auto mode?**

Each mode has its own key. `permissions.disableBypassPermissionsMode` blocks `bypassPermissions`, the mode that skips permission prompts. `permissions.disableAutoMode` blocks `auto`, the mode in which a background classifier reviews actions in place of routine prompts. Both take the string `"disable"`:

```json
{
  "permissions": {
    "disableBypassPermissionsMode": "disable",
    "disableAutoMode": "disable"
  }
}
```

Include only one key if you want to rule out just one of the two modes. Placement matters for your case: these settings are most useful in managed settings, where they can't be overridden, so that is where a team-wide restriction should go.